Quoting the cheapest run seen while choosing a Claude configuration overstates the saving. One measured migration could have claimed -50% against the winning model's own high effort setting and -48% against the old-model baseline by using its cheapest selection pass. Averaging new runs of the winner gave smaller reductions of -46% and -43% respectively, with costs taken from the eval harness's token ledger. The smaller pair is the one to publish, because an eval-driven cost search reports fresh-run means.